Whether to keep an acquired entity separate, merge it or dissolve it is a recommendation legal makes in the Day 90 phase, at high priority. Documentation for assuming or terminating benefits plans and a second push on remaining consents share that ranking. Above them, as critical, sit two items: obtaining or escalating every Required Consent by its deadline, and resolving Tier 3 contracts, the tier for change of control provisions. These make up the Day 90 legal-owns list in integration-management, from the corporate-legal plugin in Anthropic's claude-for-legal repository.